A postdoc in a yeast genetics lab wants to get better at using AI in her research, but her free time comes in scraps: a few minutes while a gel runs, a few more before a meeting. She doubts that a structured course could fit into those gaps.

"AI Fluency for Scientists (beta)" on Claude Academy suits that schedule. It is a structured program of 40 lessons that add up to about 3 hours, and a single lesson takes between 2 and 7 minutes. Most lessons are hands-on exercises carried out in Claude, so she spends the time trying things herself. If she hoped to show her supervisor a credential afterward, she should know that the course awards no completion badge. It is also still labeled beta.